Marking a new end customer as eligible needs no second request. A platform offering Enterprise Frontier Safeguards (EFS, beta) on Claude Models on Google Cloud (Google managed) includes the eligibility list's `elst_` ID in the same Python SDK call that makes the profile, on an `anthropic.Anthropic()` client:

```python
workspace_id = "wrkspc_01JwQvzr7rXLA5AGx3HKfFUJ"
client = anthropic.Anthropic()

profile = client.beta.user_profiles.create(
    name="Example Co",
    policy_attestations={"efs_edc_20261119": {"type": "list", "eligibility_list_id": "elst_..."}},
    workspace_id=workspace_id,
    betas=["platform-efs-attestation-2026-11-05"],
)
print(profile.id)
```

The workspace ID is that of the platform's default workspace. The list ID sits in an attestation of type `list` keyed `efs_edc_20261119`, sent under the `platform-efs-attestation-2026-11-05` beta.